A bill-splitting app for roommates accepts typed expenses and photos of receipts. In November 2024 its developer saw two fresh model options on the Claude API and considered moving everything to the newest one.

The two arrivals differed. An upgraded Claude Sonnet 3.5 became available on the Claude API on October 22, 2024. Claude Haiku 3.5 followed on November 4, 2024, as a text-only model.

That condition decided the plan. At launch, Claude Haiku 3.5 was a candidate for the typed expenses, but as a text-only model it could not take the receipt photos, so that path had to stay off it. The restriction lasted until February 24, 2025, when Anthropic added vision support to Claude Haiku 3.5 and enabled it to analyze images.